A bioinformatician is writing an analysis pipeline in Claude Code and wants to check published methods without leaving her terminal. She expected literature search to be available there but cannot find it.

Claude Code uses the PubMed connector, Claude's link to the PubMed biomedical database, through her Claude account. The order of setup is:

1. Connect PubMed in Claude first. An individual user does this under Settings > Connectors by finding "PubMed" and clicking "Connect".
2. Sign in to Claude Code with the same Claude account, running `/login` to switch accounts if needed, and then restart Claude Code.
3. Run `/mcp` and check that the connector appears in the claude.ai section of the list.

If PubMed isn't shown in that list, she should select "Show unused connectors" at the end of the claude.ai section.